**Q: Before asking Claude to write a `SKILL.md`, do I have to teach it the format, with frontmatter and so on?**

You don't. Claude models handle the format and structure of Agent Skills natively. A plain request to create a Skill produces properly structured `SKILL.md` content, with appropriate frontmatter and body content.

That rules out two kinds of setup people sometimes expect: a special system prompt is unnecessary, and so is a "writing skills" skill loaded to guide the authoring. Your request can concentrate on what the Skill should capture, for example the table schemas, naming conventions and filtering rule from an analysis you just completed together. Review the draft afterward for unnecessary explanations, and test it with a fresh Claude instance that has the Skill loaded.